During a code review, a team lead at an events agency opens a junior colleague's function that creates join credentials for embedded Zoom sessions. She wants a quick list of what such a payload normally holds so she can spot anything missing.

The Meeting SDK Signature Playbook, a reference in the Zoom plugin for Claude in anthropics/knowledge-work-plugins, describes the common pattern for a Zoom Meeting SDK signature payload. It typically contains fields like these:

- `sdkKey`
- `mn`, the meeting number
- `role`, which is `0` to join as attendee or `1` to start as host
- `iat`, `exp` and `tokenExp`

The playbook presents these as fields one typically sees. She can compare the function against the list, then check values too, since a wrong `mn` format or an expired `exp` or `tokenExp` can produce "Invalid signature".